In 567 lines, one startup recorded all of its invariants, covering the way it frames problems, the things that must hold no matter what, and how to prove that something works rather than trust a confident answer. The company was Zingage. Its co-founder and CEO, Victor Hunt, explained the reason in Anthropic's August 2026 "Claude Code guide for startups": in the early days, when Claude had full autonomy, it quickly delivered plausible code that departed from Zingage's architecture in ways that appeared correct and were not.